**I went hunting for a quota increase in the Google Cloud console. Wrong place?**

*That's how I raise limits for our other services, so I assumed Claude Models on Google Cloud (Anthropic managed) worked the same.*

Anthropic manages these limits, and the request form lives in the Claude Console:

1. Open the **Rate limits** page and click **Request higher limits** at the top right.
2. Complete all of the fields, including a single address in **Contact email**.
3. Click **Send request**.

Anthropic Support reviews it and writes back to that address. Your organization gets one request every 24 hours, so check it before sending. The form isn't available with HIPAA readiness, zero data retention (ZDR), or customer-managed encryption keys (CMEK). Those organizations contact their Anthropic account representative or sales.